Within the capital account formula of `nav-tieout`, a skill in the statement-auditor plugin of Anthropic's anthropics/financial-services repository, one line has its own calculation: the net income or loss allocated to the limited partner (LP). The LP's percentage is multiplied by realized plus unrealized profit and loss (P&L), net of the management fee and fund expenses.

```
  + Allocated net income / (loss)
      = LP% × (realized + unrealized P&L − management fee − fund expenses)
```